A VP of security is deciding whom to invite to a training session and worries that its title means only executives belong there. Anthropic's "Claude for Security Leaders, Level 2" workshop is aimed more widely than the name suggests. It is for security individual contributors and leaders alike, from engineers, analysts and architects to managers, directors and VPs. The fields it names are application and product security, security engineering, security operations, cloud and infrastructure security, and DevSecOps. Engineering leaders who own the security of their code are also an intended audience. The VP can therefore invite a security operations analyst, a cloud security architect and an engineering leader responsible for code security to the same free, 90-minute virtual workshop.